**I've practiced IP law for years and I like a clean memo. I assumed the ip-legal clause review tidies away those bracketed citation labels before delivery. True?**

It is told to keep them. Before delivering, the ip-clause-review skill in the claude-for-legal ip-legal plugin checks that source tags are applied to citations and that no `verify` tags have been stripped. Source tags show where a citation came from, such as `[Westlaw]`, `[user provided]`, `[web search — verify]` or `[model knowledge — verify]`. The skill says citations tagged `verify` carry higher fabrication risk and should be checked first. The same checklist requires the output to be marked with the work-product header, which comes from the `## Outputs` section of the practice profile and is to be stripped before any external delivery.